**`Unknown field 'x'. Claude Code ignores it at load time.`**

This Warning from `claude plugin validate` names a key in `marketplace.json` that Claude Code does not recognize. It covers four places: the top level, `metadata`, a plugin entry, and an entry's `relevance`. Related Warnings cover three entry fields that must be objects and are ignored at load time when they are not:

- `relevance`, an object containing topic and signals
- `metadata`, a free-form object
- `experimental`, an object containing component declarations